**Why the migration token estimate uses bands only**

Precise predictions will be wrong and will erode trust, according to Anthropic's Claude Code Migration Kit, so its token estimate for a language migration is limited to order-of-magnitude bands. The estimate exposes three multiplied drivers: the file count, the review topology and the referee price. Review topology here means one implementer, two reviewers and a fixer per unit. Every step also receives estimates of wall-clock minutes and active-attention minutes. In `prompts/00-feasibility.md`, this material goes under the heading "Cost & duration."